Kwame wants to print Claude request timings on his laptop while developing, and also send them to the team's monitoring system when its address is configured. He has been keeping two copies of his script.

One OpenTelemetry setup for the Anthropic Python SDK covers both. A tracer provider creates spans (timed steps) and hands them to span processors, which pass them to exporters. One provider can hold several processors:

```python
import os
from opentelemetry import trace
from opentelemetry.exporter.otlp.proto.http.trace_exporter import OTLPSpanExporter
from opentelemetry.sdk.trace import TracerProvider
from opentelemetry.sdk.trace.export import BatchSpanProcessor, SimpleSpanProcessor
from opentelemetry.sdk.trace.export.in_memory_span_exporter import InMemorySpanExporter

provider = TracerProvider()
memory_exporter = InMemorySpanExporter()
provider.add_span_processor(SimpleSpanProcessor(memory_exporter))
if os.environ.get("OTEL_EXPORTER_OTLP_ENDPOINT"):
    provider.add_span_processor(BatchSpanProcessor(OTLPSpanExporter()))
trace.set_tracer_provider(provider)
```

The in-memory exporter holds spans for printing. The OTLP (OpenTelemetry Protocol) exporter is added only when `OTEL_EXPORTER_OTLP_ENDPOINT` is set, so the same spans also reach the backend. The Claude Cookbook tracing notebook of October 13, 2026 used this pattern, and SDK tracing was then in beta, so span names and attributes can change.